Less than a point of accuracy is all Anthropic's analytics agent gained or lost when given raw retrieval access to thousands of earlier SQL queries. Unstructured retrieval failed to match new questions with the right precedent, the data team found. Its advice in "How Anthropic enables self-service data analytics with Claude" (June 3, 2026) is to curate that history into structured per-domain reference docs and reusable analysis patterns in skills, instead of letting the agent read it directly. The team calls this historical SQL from dashboards, notebooks and prior analyses the query corpus.